`context_window`, `service_tier`, `speed`, `token_type` and `model` are result fields of `GET /v1/organizations/cost_report`, the Claude API's legacy cost endpoint, and they share one rule. Each is `null` when the request doesn't group by `description`, and also for non-token costs. When filled, `context_window` is `"0-200k"` or `"200k-1M"`, `service_tier` is `"batch"` or `"standard"`, and `speed` is `"standard"` or `"fast"`. The `model` field has one more `null` case: token costs with no model ID.